A Commuter Who Wanted to Check Her Accounts on the Train

Priya, a dental hygienist, rides a crowded train each morning and likes to look over her money during the trip. She had stopped doing it because the person pressed against her shoulder could read every figure on her screen.

The Claude changelog addressed this kind of situation on December 18, 2026, when it announced that privacy mode was available for Personal Finance. Personal Finance is a beta feature of Claude for individual accounts. The announcement put the purpose plainly: "You can now open Personal Finance, in beta, without showing your balances to everyone nearby." With privacy mode switched on, Priya can open Personal Finance in Claude while the train is full, and her balances stay hidden from the people standing around her.